Event Subscriptions is the Slack app page configured after the server is up in the claude-quickstarts Managed Agents bridge setup. `bun run dev` must already be running. Then toggle the page On, set the Request URL to `<url>/slack/events` (with `<url>` being the public tunnel URL), add the bot event `app_mention`, and save changes. For DMs, also add `message.im` and turn on App Home → Messages Tab. Finally, run `/invite @your-bot` in a channel; without the invite, `chat.postMessage` fails with `not_in_channel`.